**Max size for a skill served over MCP?**

Servers implementing the MCP Skills extension (`io.modelcontextprotocol/skills`) SHOULD NOT exceed 512 files or 16 MiB per skill. Both figures include `SKILL.md`.

On the other side, hosts MUST support skills up to these limits and MAY support larger skills. The numbers aren't a hard protocol cap, but they mark what a server author can rely on. A skill within 512 files and 16 MiB is a size that every conforming host has to support. A skill beyond either limit depends on whether a particular host has chosen to support larger skills, and a host isn't required to.